Marisela Ortega works in the central IT office of a mid-sized university. Students and lecturers keep asking her whether the institution has its own way to use Claude, and her director wants to know what the university version is called and who would be responsible for launching it.

The offering she is looking for is Claude for Education, which Anthropic provides for use at universities. Setup belongs to people in the Owner or Admin roles, so those are the people Marisela's office needs to identify. In the Claude Help Center, the article "Get started with Claude for Education at your university (for Owners/Admins)" is addressed to them. For the students and lecturers who only want to use it, she can point to a separate article, "Use Claude for Education at your university."